Following metabolite flux through pathways in real time is a project that captures a process rather than a snapshot. So are time-resolved cell atlases with lineage tracing through entire development, and an understanding of growth factor signaling that matches our understanding of turning a key in a car engine. These three serve as the examples for "Static vs. Dynamic Understanding", the fourth intuition pump, or ideation prompt, in the scientific-problem-selection skill of Anthropic's Bio-Research plugin.